"The bucket passed its test, so why is the sandbox folder empty?" asks a developer at a shipyard whose welding-inspection agent runs on Kubernetes. In self-hosted Claude Managed Agents, the Files API (in preview) and copying files in and out of sandboxes aren't always one switch. What is required depends on how the deployment runs:

- **Docker Compose:** turning on the Files API starts copying, with nothing more to enable.
- **Kubernetes:** the operator turns on the Files API and also turns on copying.
- **Workers that the operator starts:** these need another way to move data in and out.

The shipyard has completed only the first half of the Kubernetes setup. Copying is what makes attached files appear under `/mnt/session/uploads` and makes files under `/mnt/session/outputs` downloadable, so the operator still has that step to take.